**Q: Quick check on the Zoom Video SDK for Linux: muting and subscribing to raw audio both live on the same helper object, right?**

Right. Both belong to `IZoomVideoSDKAudioHelper`, which you get by calling `getAudioHelper()` on the SDK object, named `video_sdk_obj` in the Zoom plugin's Video SDK Linux guide. The guide lists five calls on it. `startAudio()` and `stopAudio()` start and stop audio, `muteAudio(true)` mutes it, `subscribe()` turns on raw data callbacks, and `unSubscribe()`, spelled with a capital S, ends that subscription.

```cpp
IZoomVideoSDKAudioHelper* audio = video_sdk_obj->getAudioHelper();
audio->startAudio();
audio->stopAudio();
audio->muteAudio(true);
audio->subscribe();    // For raw data callbacks
audio->unSubscribe();
```